Three of the seven platforms that offer Claude's search results feature list it for a second API besides the Messages API. They are Claude Models on Google Cloud (Anthropic managed), Claude Platform on AWS and the Claude API, and the listing covers all models. That second API is Managed Agents, which accepts `search_result` blocks (text labeled with a source and title) when they arrive in tool results.